**The continuity condition for kept turns**

Kept turns are the messages that follow a compaction block on the Claude API (beta header `compact-2026-09-04`). On a model with preserved thinking, `claude-sonnet-5-6` for instance, their thinking stays valid only if they pick up exactly where the summarized messages ended. Each kept message goes out as it stands in your history. Nothing that was summarized gets sent a second time. The seam between the last summarized message and the first kept one must be intact, with no message dropped from it and none inserted.